A bike-share operator sells its support assistant to cities that each pick their own cloud. The assistant checks dock availability at several stations in a single step, and the product lead asks whether any deployment would lose that ability.

The ability is parallel tool use: Claude returning multiple tool calls in one response. Through the Messages API, its status is Available, rather than beta, for all models on each of these platforms:

- Claude API
- Claude Platform on AWS
- Claude Models on Google Cloud (Anthropic managed)
- Claude Models on Google Cloud (Google managed)
- Amazon Bedrock
- Amazon Bedrock (bedrock-runtime)
- Microsoft Foundry

It is on by default in the Messages API, so the station lookups need no opt-in. Managed Agents has narrower coverage: beta, on the first three platforms above only.